A frustrated customer searching for an answer is the reader a knowledge base article should be written for, and such a reader calls for clear, direct and helpful writing. That customer also has to be able to locate the article, so each one should turn up in search for the words a customer would type. Both practices are set out by /kb-article, a skill in the customer-support plugin of Anthropic's knowledge-work-plugins repository.